**Q: What does Capitec Pulse do when it can't work out the problem? And is its guess stored afterwards?**

Capitec Pulse is the South African bank's system, running on Claude through Amazon Bedrock, that builds a picture of a caller's likely problem before the call connects. Where it cannot anticipate the problem, it stays quiet. Group CIO Andrew Baker stated the principle in Anthropic's case study: "Let's either be accurate or say nothing." As for storage, Capitec Pulse holds its picture of the caller's problem in memory and destroys it the moment the call ends.